**Where Claude's comment ahead of a tool call arrives**

Before calling a tool such as `get_weather`, a model on the Claude API may make a remark to accompany the call. An application that displays these remarks has two places to look in the response content. One is a `text` block. On some models the remark is instead carried by a `thinking` block, the block type also used for reasoning, and in that form it is called a progress update.